**Notification failures that `isSent` doesn't cover**

Checking `isSent` on the result isn't enough to catch every failed notification in a Claude Code mod, because some failures produce no result at all. A failed write to the terminal is one. A `{ deny }` returned by some other mod's `ui.notify` hook is another, and passing a non-string value as the text is the third. In each of them, the promise from `$.ui.notify` is rejected, not resolved.